The marketing lead at a coffee subscription company wants the ordering widget in Claude to look exactly like the company website. Jonas, the designer, fears the opposite outcome: that fitting into Claude means erasing the brand altogether.

The widget is an MCP App, an interactive interface that appears within Claude's conversation, and its visual design can satisfy both concerns in part. An MCP App should feel native to its environment while maintaining consistent visual hierarchy and accessibility standards, so a straight copy of the website's look isn't the goal. The brand can still be expressed in three ways: accent colors, custom controls, and content.

Jonas can keep the overall interface consistent with Claude, then use the company's signature color as an accent, design his own roast selector control, and feature the company's product photos and wording.